Failed requests, with their contents still private, are what can follow when one particular MCP tunnel credential in Claude Enterprise is stolen alone. Its holder can redirect your requests to their own tunnel client but can't read them, because the tunnel's TLS session encrypts them for your proxy. That credential is the connect token. Adding a setup token to it lets the attacker register a certificate authority (CA) of their own, which opens the way to reading requests. Helm and Docker Compose deployments each have a revocation step for the setup token, to be carried out after setup.